**One-time preparation versus preparation for every session**

Marcus maintains a data pipeline and has two chores to automate around Claude Code. A CI job should install dependencies once when a runner is built, and every working session should begin with the current branch name in Claude's context. He planned to put both in one script.

Claude Code has a separate hook event for each chore. Hooks are handlers that run automatically at points in Claude Code's lifecycle. The `Setup` event is intended for one-time dependency installation or scheduled cleanup that you trigger explicitly from CI or scripts, through `--init-only`, `-p --init`, or `-p --maintenance`. The dependency install belongs there.

Per-session initialization belongs in a `SessionStart` hook instead. Marcus moved the branch lookup to `SessionStart`, whose plain-text stdout Claude Code adds to Claude's context, and left the install on `Setup`.